**A leftover mail password variable in self-hosted Managed Agents**

Deleting the mail username from the settings of a self-hosted Claude Managed Agents server can leave its password behind in the environment. The server counts a password with no username as a settings error and logs `the CMA_MAIL__PASSWORD environment variable is set and mail.username is not`. Clear the leftover `CMA_MAIL__PASSWORD` variable, or put `mail.username` back. A restart of the server completes either fix.